**Worked example: resuming a paused turn on a message thread**

An agent runs on `claude-opus-5-6` using a Claude API message thread (beta, header `message-threads-2026-08-12`), where the server holds the conversation and each request sends only new messages. The agent's latest response, stored in the Python variable `paused`, came back with `stop_reason: "pause_turn"`. The thread was created with no fixed fields other than the model and this one beta.

A prompt such as "please go on" does not work, since the API refuses a new `user` message while a turn is paused. The correct request continues from the paused response with an empty list:

```python
resumed = client.beta.messages.create(
    model="claude-opus-5-6",
    max_tokens=1024,
    messages=[],
    thread={"type": "continue", "previous_message_id": paused.id},
    betas=["message-threads-2026-08-12"],
)
```

After this succeeds, `paused.id` is used up. Threads are append-only and a response `id` can be continued a single time, so the agent's next request must point at `resumed.id`, now the newest one.

Suppose instead that the request returns a 404 error. The agent then replays: it sends the entire conversation, with the paused response included, in a new request with `thread={"type": "create"}`.

The SDK thread helper, an object that builds thread requests, reduces all of this to one call. With a Python helper made by `client.beta.messages.thread(...)`:

```python
resumed = thread.send()
```

Called without messages, `send()` issues the empty continue request and performs the replay if a 404 comes back. The method is named `Send()` in Go and C#, and `send_message()` in Ruby.

One condition changes the procedure. When the request enables Resumable Messages, a separate beta feature, other steps apply after a `pause_turn` stop, and also after `max_tokens` and `server_timeout` stops. In that setup, follow the Resumable Messages guidance for message threads.